In the webinar "Building Agents with Claude Opus 4.8: Live Demos with Letta and Browserbase," the speakers cover, by Anthropic's description, what makes Claude Opus 4.8 uniquely capable for Letta's and Browserbase's use cases. The teams also discuss what surprised them, what did not work at first, and which design decisions unlocked the most value from the model. A Q&A is part of the session as well, with the two product builders and an Anthropic team member.